Compose-style prompting, which has the image model build a new frame, is limited by the QuickDesign skill's avatar reference to cases that actually need one. The reference, in the quickdesign plugin of anthropics/claude-plugins-community, gives four: the setting must change; several things change at once (outfit, pose, setting and lighting); the uploaded photo is too far from the target composition to edit, as with a portrait and a full-body target; or the user explicitly asks for a "polished" or "studio" look.